**Thinking: restate, test, check, drop**

Thinking, on Claude Platform, consists of several moves that come before the answer. A supported model such as Claude Opus 5.6 restates the problem, tests approaches to it, checks the results, and drops the paths that don't hold up. It then writes its answer from that work. On a question about whether a discount or a coupon should be applied first, for instance, Claude works out both orders and afterwards recommends the cheaper one.